**`requires_action` in Claude Managed Agents**

`requires_action` signals that the agent in a Claude Managed Agents session (beta `managed-agents-2026-04-01`) is not finished. The session is waiting on the client. What it waits for is either an answer to a tool call that paused for approval, sent as a `user.tool_confirmation` event, or the output of a custom tool that the client runs itself, sent as a `user.custom_tool_result` event. Both are POSTed to `/v1/sessions/$SESSION_ID/events`.